**The AWS tile on the Workload identity page**

The **AWS** tile starts the Claude Console wizard that prepares Workload Identity Federation (WIF) for an Amazon EKS workload. WIF lets the workload authenticate to the Claude API by exchanging an OIDC identity token. To reach the tile, open `platform.claude.com/keys/workload-identity` and click **Connect workload**. The wizard then registers the federation issuer, creates a service account and creates a federation rule. Entering the values in the wizard is one option; the identical values can be sent to the Admin API instead.